# Design note: what Claude Code background sessions won't redo or discard without you

Claude Code's handling of failed background sessions separates resuming saved work from repeating or destroying work. Four cases show where the line falls.

**A conversation resumes.** A session's terminal runs in a host process. When that process dies, the conversation is still saved. Pressing `Enter` on the failed row in agent view starts a fresh host process and the conversation picks up again.

**A shell command is not repeated.** For an agent view row that runs a shell command, the same host failure shows `terminal host process died — its output is gone; the command was not run again`. Claude Code never reruns that command for you, and `Enter` and `claude attach` don't restart the row. To run it again, you dispatch it again.

**An original prompt is not replayed.** Opening the row of a session that ended while the background service was off normally resumes its conversation. Transcript cleanup may have removed that conversation in the meantime, for instance after the machine was off for weeks. Claude Code then reports "This session's saved conversation is no longer on disk" and refuses to open the row, rather than re-running the prompt unasked.

**Unpushed commits are discarded only on a separate step.** If deletion is refused because the session's worktree has unpushed commits, the message may offer to discard them. You act on the offer by pressing `Ctrl+X` twice on the row, or by running the printed command:

```bash
claude rm <id> --discard-unpushed <commit>@<worktree-id>
```

Before doing either, confirm that the worktree, the commits and any uncommitted changes are all expendable. Should Claude Code refuse again, its new message says what to do next.